**`claude --cloud` printed `Branch <name> is not on GitHub`. I figured that meant it aborted, but there's a session running. What code is it working on?**

That line doesn't mean the command stopped. The Claude Code cloud session still starts, just not from your branch. Read the rest of the line, because it names the starting point used instead. That is either a pushed commit from your branch's history or the repository's default branch.

Two kinds of work are missing from that session: commits that exist only on your machine, and uncommitted changes. Claude won't find them there, so check the named starting point before relying on the session.